**Q: I've always told staff that they have to sign in again before Claude for Government will move them to the organization in their provisioning rule. Is that still right?**

That advice is out of date. Claude for Government release 2026.10.21.2 changed directory sync (SCIM) so that existing members can move to their provisioning rule's organization without signing in first. Plan for two side effects: the move signs the member out, and it resets both their role and their seat tier. After such a move, expect the member to sign back in, and check that their role and seat tier are the ones you want them to have.